Hermoso's listing in the Claude marketplace says the plugin can take a user's own website live from Claude, with the user's domain, email forwarding and payments. The same listing adds that Hermoso helps get that site found in search engines and in AI answers, so the plugin covers both launching a site and making it discoverable.